Sometimes you want a Claude Code plugin to stop taking part in your sessions but would rather keep it installed. An enabled plugin is part of every session, so the fix is to disable it instead of removing it. From within a session, do this through `/plugin`; from your shell, use `claude plugin disable`.